**Checking which skills, MCP servers, hooks, and CLIs a Claude Enterprise plugin includes**

A reviewer can see what members get from a plugin by reading one list on the Claude Enterprise Plugins API plugin object. Skills come first, followed by MCP servers, commands, agents, hooks, and CLIs, sorted by name within each type. Entries have the shape `{"type", "name", "description"}`, where `type` is `skill`, `mcp_server`, `command`, `agent`, `hook`, or `cli`. A hook is named by its triggering event, a CLI by its executable, and an MCP server by its manifest key, and none of these three ever has a description. The list reflects the served version and is `null` if unrecorded. Its field name is `components`.